**Call time limits with async tools**

Calls keep their time limits in a Claude Managed Agents session with async tools (beta):

| Call | Time limit |
| --- | --- |
| `bash` | About 5 minutes |
| MCP tool | About 4 minutes |
| MCP tool whose server keeps streaming its response | About 5 minutes |
| Other tools run by `EnvironmentWorker` or the session tool runner (latest SDK version) | 325 seconds |
| Custom tool call that your code answers without either helper | No time limit of its own |

A call that becomes an MCP Task is the exception, because async tools change its time limit.